A freelance app developer, Elliot, closed his terminal last night and wants to pick up the Claude Code session he had been driving from his phone. He also has several sessions scattered around and cannot tell which are disconnected and which run in the cloud.

Claude Code 2.1.229 documented the command for resuming the most recent Remote Control session:

```bash
claude remote-control --continue
```

The same release made the session list easier to read. The `ListAgents` tool began marking disconnected Remote Control sessions as `offline` and labeling the user's cloud sessions as `cloud`. In Elliot's list, an `offline` mark identifies a Remote Control session that is disconnected, and a `cloud` label identifies one of his own cloud sessions.